A `session.thread_status_idle` event on the primary thread (the session-level stream) of a Claude Managed Agents (beta) session can report a subagent that is blocked on your client:

```json
{
  "type": "session.thread_status_idle",
  "id": "sevt_01ABC...",
  "session_thread_id": "sthr_01DEF...",
  "agent_name": "code-reviewer",
  "stop_reason": {
    "type": "requires_action",
    "event_ids": ["sevt_01XYZ..."]
  }
}
```

Here `id` is the idle event's own identifier, while `session_thread_id` and `agent_name` say which thread and agent stopped. Inside `stop_reason`, the type `requires_action` means the client has to respond, and `event_ids` holds the IDs of the pending events.